**When is it safe to code "non-empty `thinking` block means status note"?**

Under exactly two settings. The status notes are called progress updates: what Claude writes between tool calls, returned as `thinking` blocks on supported models such as Claude Opus 5.6 and Claude Fable 5.1.

1. Thinking `display: "updates"`, sent together with the `thinking-display-updates-2026-08-18` beta. Each `thinking` block that carries text is then an update.
2. Thinking `type: "between_tools"` on Claude Sonnet 5.5. This needs no beta, gives the same guarantee, and produces no reasoning blocks at all.

The rule breaks under `display: "summarized"`. Updates have text there too, but nothing separates them from reasoning. Even under the two safe settings an update block can be empty, so show nothing for the empty ones.